# Group DM or one-to-one DM: choosing where to message Claude Tag

Both kinds of Slack direct message can include Claude Tag, Anthropic's Claude agent for Slack, but they run on different identities. The one-to-one column below applies to a user who has connected a Claude account.

| | Group DM with Claude | One-to-one DM with `@Claude` |
| :- | :- | :- |
| Claude acts as | Its own service accounts | You, on your claude.ai account |
| Your personal connectors | Only for a task you ask for, after you allow it | Available to the session |
| Usage bills to | The organization | Your seat |

**Pick a one-to-one DM** for a personal task, or when you want data reached under your own authenticated identity. The session uses your connectors and credentials, and most results carry your name. Pull requests are the exception, because the Claude GitHub App authors them from one-to-one DMs too.

**Pick a group DM** when several people are in the conversation and Claude acting under its own accounts suits the work. The organization covers the usage there, whichever participant typed the request, and nobody's seat is charged for it.

**Needing one of your own connectors does not force you out of a group DM.** Personal connectors are the connectors on your own claude.ai account, and Claude Tag can draw on them in a group DM under the same two conditions as in a channel: the task has to be yours, and you have to allow the use. Claude asks before it starts, and that part of the work runs with your permissions and is recorded under your name.